# Reference: reading the output of handbook-updates

The handbook-updates skill in Anthropic's employment-legal plugin reports on a proposed employee handbook change in a fixed Markdown template headed `## Handbook Update: [Section name]`. It has five parts.

**Change** holds the diff of old and new language.

**Cross-reference impact** is a table:

```markdown
| Section | References changed section | Still accurate? | Fix needed |
|---|---|---|---|
| [name] | [how] | ✅/⚠️ | [what] |
```

It records the result of the handbook search that the skill assigns to Claude. That search covers other policies that cite the changed section, defined terms the section uses or defines, and state supplements that modify it. References broken by the change are flagged.

**State supplement impact** is a second table, giving the state, what its supplement currently says, its status after the change (still valid, obsolete or needs update) and the action (none, update or new supplement needed).

**Promise check** carries a flag and a jurisdictional risk note if a benefit is being reduced.

**Ready to publish** is a checklist:

```markdown
- [ ] Cross-references updated
- [ ] State supplements updated
- [ ] [If benefit reduction: notice/consideration addressed]
- [ ] Version number and date updated
- [ ] Acknowledgment process (if required)
```

When matter workspaces are enabled, the skill tells Claude to write this output to `~/.claude/plugins/config/claude-for-legal/employment-legal/matters/<matter-slug>/`. Under that setting Claude also loads the active matter's `matter.md` for context and overrides, and must not read files from any other matter unless `Cross-matter context` is `on`.